**Everything on the Claude API list except Mythos Preview**

Remove Claude Mythos Preview from the Claude API's models for summarizing during a live conversation, and what is left is Claude Haiku 5.5; Sonnet 4.6, 5, 5.5 and 5.6; Opus 4.6, 4.7, 4.8, 5, 5.5 and 5.6; Mythos 5, 5.1 and 5.2; and Fable 5, 5.1 and 5.2. Exactly that set is supported for the background compaction beta of the Messages API on two platforms: Microsoft Foundry (hosted on Anthropic) and Claude Models on Google Cloud (Google managed).